`read -rs TOKEN` silently reads a token at a prompt in the commands that store connect tokens and setup tokens while a Claude Enterprise MCP tunnel's domain or ID is corrected. Each command runs in a subshell, tests `[ -n "$TOKEN" ]` so that an empty entry stores nothing, and pipes `printf %s "$TOKEN"` to a command reading `/dev/stdin`. The Helm version for the setup token, using the default name `mcp-tunnel`, deletes any old Secret first:

```bash
kubectl -n mcp-tunnel delete secret tunnel-setup --ignore-not-found
(
  printf 'Setup token: '; read -rs TOKEN; echo
  [ -n "$TOKEN" ] && printf %s "$TOKEN" |
    kubectl -n mcp-tunnel create secret generic tunnel-setup \
      --from-file=setup-token=/dev/stdin
)
```